**Required context for a Claude syllabus map**

Claude needs one thing to map the dependencies in a course: the working syllabus, attached to the chat. A PDF is one suitable format, such as the file from a previous run of the course. The document does not have to be elaborate. A list of topics with their week numbers gives Claude enough to draw the graph of which topics depend on which.